A car rental company's booking client has run without trouble for a long time. The product manager now wants the agent to stay responsive during slow fleet lookups and calls it a one-line change.

Turning on async tools in Claude Managed Agents (beta) does take one setting at session creation, `async_tools` set to `{"type": "enabled"}`, but a client written for sessions without it needs a review first. Several idle events can list the same call. A webhook for a call might never come. Other events can sit between a call and its result, and a `user.custom_tool_result` may come from the server or a script. A thread at `requires_action` can go `running` without all its answers. Failed turns also show in `stop_details` and `session.error` events, and calls made during a disconnect still need answers. Each of these can break an assumption in the old code.